**One conversation ID across several `Messages.Create` calls in C#**

A support assistant written with the Anthropic C# SDK may call the Claude API several times during a single exchange with a user. To give those calls a shared ID for OpenTelemetry tracing, derive a client from the existing one and send that exchange's requests through it.

```csharp
var conversation = client.WithOptions(options => options with
{
    OpenTelemetryRequest = new() { ConversationId = "conv_42" },
});
var message = await conversation.Messages.Create(parameters);
```

`WithOptions` does the deriving, and the ID `"conv_42"` sits in `ConversationId` on the `OpenTelemetryRequest` option.